**A script that worked this morning now fails**

Your script's requests succeeded until you signed in with the `ant` CLI to read flagged messages through the beta Safety Cases API on Claude Platform. That sign-in set `flagged-messages` as the active profile for all clients on the machine, and its token can do nothing except read flagged messages. Once the reading is done, sign out of that profile and return to the one you used before. The first command is for that case, and the second is for a machine with no other profile:

```bash
ant auth logout --profile flagged-messages
ant auth logout --all
```